`filesystem.allowWrite` and `filesystem.allowRead` in Anthropic Sandbox Runtime (srt) become NTFS access control entries (ACEs) on Windows. An `allowRead` path gets an inheriting `READ|EXECUTE` ALLOW ACE. An `allowWrite` path gets an inheriting `MODIFY` ALLOW ACE (`READ|WRITE|EXECUTE|DELETE`), so the sandboxed process can create, modify and delete files inside the working tree:

```json
{
  "filesystem": {
    "allowWrite": ["."]
  }
}
```

`FILE_DELETE_CHILD` is withheld from the write grant. That is defense-in-depth for the deny entries srt stamps on denied paths, not a guard on the tree root.